**What `replayed: true` should and shouldn't change in a client**

`replayed: true` flags repeated output in the stream of a resuming request under Resumable Messages (Claude API beta, header `resumption-2026-10-08`). The block that was incomplete at the pause is streamed again from its beginning, and the repeated part carries the flag. It should change one thing: the display skips output that the user has already seen. It shouldn't change how the block is built. Assembly uses every delta, meaning every incremental piece of the stream, with the replayed ones included.